An Owner has set up custom roles so that a research group keeps running tasks on its own laptops. Now she switches on the setting that moves other staff to the cloud, a list of roles appears, and her instinct is to confirm it as is.

She should review the list first. In an organization preparing Cowork under the HIPAA configuration, turning on the **Chat and Cowork unified** toggle opens a list of roles, and that list selects the custom roles that can have the capability. Any role belonging to members who should stay on Cowork (local mode), the local sessions in Claude Desktop, must be cleared before she confirms. Those members need the role **Custom**, with every custom role including Cowork and leaving out **Chat and Cowork unified**. Once unified Claude is on for a member, tasks they start in a conversation run in the cloud.